**Walkthrough: giving a new team its own Claude workspace and CI deployment**

A research team needs a fresh Claude API workspace and Managed Agents resources deployed there from GitHub Actions. With Anthropic's Terraform provider, the work spans two configurations. The provider authenticates ahead of planning and the credential fixes the workspace, so a single `terraform apply` can't create the workspace and also manage those resources.

**Configuration one** creates the workspace and a federation rule, which lets a workflow trade its OIDC token for a short-lived access token acting as a service account. Apply it after `ant auth login --profile admin --scope org:admin`.

```hcl
resource "anthropic_federation_rule" "deploy" {
  name      = "research-deploy"
  issuer_id = anthropic_federation_issuer.github.id
  match = {
    claims = {
      repository_id       = var.github_repository_id
      repository_owner_id = var.github_repository_owner_id
      ref                 = "refs/heads/main"
      event_name          = "push"
    }
  }
  oauth_scope = "workspace:developer"
  target = {
    service_account = { service_account_id = anthropic_service_account.ci.id }
  }
  workspace_id = anthropic_workspace.research.id
}
```

The claims identify the workload by repository, owner, branch and triggering event. Repository and owner appear as numeric IDs because a name can be reused by someone else after a rename or deletion. The issuer and service account, declared in the same configuration, are passed as references instead of literal strings. Terraform then destroys the rule first, which matters because the API can't archive either object while an unarchived rule refers to it.

**Configuration two** runs with a credential for the new workspace. Its default provider block places Managed Agents resources in the workspace where that credential acts, which must already exist at plan time. Put the workspace's ID in the block's `workspace_id`, so a credential acting elsewhere stops the run. With a personal or service account key scoped to the organization, `workspace_id` picks the workspace instead.